**Q: I found a `skills/` directory in anthropics/claude-code-playground on GitHub. These are official, supported Anthropic skills, right?**

No. The `skills/` directory of anthropics/claude-code-playground holds reusable skills that the Anthropic DevRel team uses itself and that are not part of the official plugin marketplace. The repository's README says plainly, "This is not an official Anthropic product," and calls it a playground of things the DevRel team found useful or fun and wanted to share. Entries come as-is, with no support and no guarantee that they still work. The DevRel team maintains the repository, but it warns that examples may break as Claude Code, the Claude API and the models change.